A PHP site for local events turns organizers' emails into machine-readable calendar entries. It was written for Claude Opus 4.5 and requests the JSON shape through `output_format`. The maintainer is switching to Claude Fable 5.2 and needs the current name for that setting.

The feature is structured outputs. Code from Claude Opus 4.5 or earlier replaces `output_format` with `output_config.format`, and the spelling varies by SDK:

- PHP and Java: `outputConfig.format`
- Ruby: `output_config.format_`, with a trailing underscore
- C# and Go: `OutputConfig.Format`

The events site therefore sets `outputConfig.format`.

One exception applies. In an organization that uses customer-managed encryption keys, Claude Fable 5.2 doesn't support structured outputs. Requests there send neither the old parameter nor the new one, and the application validates the returned JSON in its own code.